**We want a Claude Agent SDK agent to write a report every night. Do we really have to stand up a server for that?**

You don't. A nightly report is a job-shaped task: each invocation is independent of the others, taking input, producing output and stopping. The Claude Cookbook recipe "Hosting your agent" covers this case with ephemeral hosting (Tier 1a), where a Docker container runs its Python agent on a single prompt, prints the result and exits. You can launch it from a cron job, a queue worker, a CI step, or any other place where you would run a CLI. Invoice processing, batch translation and one-off analysis fit the same pattern. The condition is independence: every `docker run` begins a fresh session, so a task that needs follow-up turns has outgrown this tier.